**The (fast) label on Claude's Slack replies**

A reply marked (fast) in Slack means the thread is in fast mode, a Claude Tag feature added on October 5, 2026, in the Claude Code 2.1.290 release. Turning the mode on can also change the thread's model, since the thread moves to Opus when that is needed. The switch is a mention of Claude with `!fast`, and `!fast off` reverses it.